# What the severity counts in a Claude Code Review check run cover

Code Review, the managed service that reviews GitHub pull requests for a Claude organization, records three counts in its `Claude Code Review` check run: `normal` for Important findings (bugs to fix before merging), `nit` for minor issues, and `pre_existing` for bugs that predate the pull request. What those numbers include depends on how the check run came about.

In the ordinary case the counts are cumulative for open threads. A finding from an earlier review of the same pull request is still counted as long as its thread is open. The exception is a check run that kept an earlier result, which can happen after a push that leaves the added and removed lines unchanged.

One such check run is titled `Code review skipped — no new changes`. No Important finding from the earlier review remains open under that title, and the counts exclude earlier nits and pre-existing findings even when their threads are still open. A zero under `nit` there does not show that every nit was resolved.

A different title, `Code review skipped: PR Steward's own push`, marks counts copied from the last review. PR Steward can push fixes for Important findings, so the copied numbers may still include issues it has since fixed, and they say nothing about problems in the commits that Code Review skipped. Commenting `@claude review` updates them. A CI job that fails on this title forces a review of those commits before the merge.

After a push that kept the earlier result, **Re-run** on the check run also starts a new review, as it does after a failure or timeout. It works only when the pull request comes from a branch in the same repository. A review whose session was interrupted gets one automatic retry, which the check run's summary announces.